A new hire at a solar-panel quoting startup is asked to script encryption setup for Claude Platform on AWS. He plans to call the platform to generate a fresh key, and later to switch old keys off through the same API.

The encryption key IAM actions do a narrower job. They manage customer-managed encryption key (CMEK) registrations, which are the organization's record of which AWS KMS key ARNs are registered. `RegisterKey` authorizes `POST /v1/organizations/external_keys`, and `GetKey`, `ListKeys`, `UpdateKey`, and `DisableKey` cover the remaining routes for those records. None of the five creates, changes, or disables a key in AWS KMS.

His script therefore needs a key that already exists in AWS KMS, and it uses `aws-external-anthropic:RegisterKey` to register that key's ARN. The key actions are account-scoped, so the policy sets `Resource: "*"` rather than a workspace ARN.